One variable does two jobs in a community theatre's season-planning chat: the extracted reply text is shown on screen and also saved as the assistant's turn. That was harmless until the Python service turned on compaction, the Claude API beta (`compact-2026-01-12`) that summarizes earlier context server-side on Fable / Mythos 5/5.1/5.2, Opus 4.6+ and Sonnet 4.6+.

When compaction fires, the API returns a `compaction` block, and that block must be sent back on subsequent requests. Extracting only the text drops it. The two jobs need separate values:

```python
# History: the whole content list, compaction block included
messages.append({"role": "assistant", "content": response.content})

# Display only
reply = next(block.text for block in response.content if block.type == "text")
```

Because the default trigger is 150K input tokens, a short test conversation never produces the block and will not expose the mistake.